A visitor kiosk at a science center shows "connection lost" if its stream stays quiet for too long at the start. The message sometimes appears just before a perfectly good answer from an unexpected model.

The kiosk runs on the Claude API with server-side fallback (beta header `server-side-fallback-2026-07-01`), which hands a refused request to another model. If the requested model refuses before producing any output, the stream holds back its first event until the fallback attempt has started. The kiosk's watchdog should allow for that wait rather than treat early silence as a dropped connection.

Once events flow, `message_start` already names the fallback model rather than the requested one. The first content is a `fallback` block recording the handover, and the answer follows it. The display code should skip that block and start rendering with the content after it.